Create Bundle Credential is the Claude Tag endpoint in Anthropic's beta organization API that adds a credential to a Bundle.

```
POST /v1/organizations/claude_tag/bundles/{bundle_id}/credentials
```

Sessions that use the Bundle can then reach the credential's hosts and paths with any HTTP method, and Claude Tag adds the credential to those requests. In an Anthropic-hosted environment, this does not apply to Claude's fetch tool or to API requests and Git operations on GitHub.